**Why old Go client code stops matching the SDK**

If older Go code calls variant constructors by names that no longer exist, or depends on "is present", the cause is the breaking release 1.0.0 of `anthropic-sdk-go` on 2025-05-21, which renamed the former and removed the latter. Code older still faced the v2 migration, a breaking change that the Anthropic Go SDK shipped on 2025-03-25 in release 0.2.0-beta.1.